**Q: Claude Code is complaining about a permission rule, but between settings files and command-line flags I've honestly lost track of where I wrote it. Is there a quick way to find out?**

Run `/permissions` inside the Claude Code session and select the rule. Its details state where it comes from. Origins you may see include:

- `From project local settings`
- `From CLI argument`, for a value passed with `--disallowedTools`
- `From enterprise managed settings`

This helps most with the short warning rows below the startup banner, such as `⚠ Deny rule Bsh matches no tool · check for typos`, which repeat the rule itself. Once you know the origin, fix the rule there. A rule marked `From enterprise managed settings` is the exception: you can't change it yourself, so forward the warning to whoever maintains your managed settings.